Some deliverables suit an on-screen page and others must be submitted, printed or edited in another program. Anthropic's small-business plugin can leave that call to each skill: dashboards and screens become artifacts, and proposals, application narratives and redlines go out in whatever document format the skill already names. That setting is the `best for skill` output preference. Owners who always want a file instead pick `docx` or `md`, and the skill then explains that their preference is why no page was built.